**Where the Claude Console's authentication methods stop applying**

The Claude API requires a credential on each request, and it reads that credential to tell who sent the call: you, for instance, or a service account (a named, non-human identity) in your organization. Four methods supply such a credential: CLI sign-in, Workload Identity Federation, App Attest, and the Developer API key. Their territory has two boundaries.

**The boundary of purpose.** These four methods exist so that code can call Claude, as when it sends a message. Administering an organization is a different job. A script that invites members or reads usage falls under Admin API keys and tokens.

**The boundary of platform.** The four methods serve accounts and organizations in the Claude Console, found at `platform.claude.com`. Code that reaches Claude through a cloud platform presents that platform's credentials. This holds for Claude Platform on AWS, Claude Models on Google Cloud, Claude in Microsoft Foundry, and Amazon Bedrock.

Amazon Bedrock deserves a closer look, because it has two offerings whose names differ by one preposition:

| Offering | Identifier | Use it for |
| --- | --- | --- |
| Claude in Amazon Bedrock | `bedrock-mantle` | The Messages API at `/anthropic/v1/messages` |
| Claude on Amazon Bedrock | `bedrock-runtime` | The `InvokeModel` and `Converse` APIs, and SDK clients such as `AnthropicBedrock` |

A developer who inherits code that uses the `AnthropicBedrock` client is therefore working with `bedrock-runtime`. One whose requests go to `/anthropic/v1/messages` on Bedrock is working with `bedrock-mantle`. Both authenticate with the cloud platform's own credentials.